Sending Claude for M365 telemetry directly to Grafana Cloud or a similar managed OTLP ingest endpoint generally does not work, since such services expect server-to-server export and usually leave browser CORS preflights unanswered. Putting the backend's credential in the add-in's export headers would also deliver it to the browser of every signed-in user. An intermediary solves both problems by accepting the browser's requests and authenticating to the backend itself when it forwards the data. That intermediary is an OpenTelemetry Collector you run, with the `cors` block set on its OTLP HTTP receiver.